**Our sessions have been slower to get going since we attached the whole team's skill library to every agent. Related?**

It can be. In Claude Managed Agents (beta), mounting more skills increases the time the session's sandbox takes to start. There is a second cost as well: each skill you add takes a modest amount of the session's context window, because it brings instructions and metadata that help the model use the skill.

The fix is to trim each agent's `skills` array down to what that agent needs for its task. An agent that only builds spreadsheets, for instance, can keep the pre-built `xlsx` skill and drop the ones for unrelated work.